Parallel Claude Code sessions, full instances that each work a separate task in their own Git worktree, have a sensible starting count of two or three. The practical ceiling is the number of streams that one person can review properly. An engineer should therefore add sessions only while review is keeping up with the ones already running.